**`BetaComputerToolsetConfigs`**

`BetaComputerToolsetConfigs` is an object in the Claude API beta Messages reference that holds per-member configuration for `computer_toolset_20260801`. A member is one individual tool in the toolset. The object has one optional field per member tool, and each field is keyed by the member name. That name matches the one the member's `tool_use` blocks carry, so the tool whose blocks contain the lines below is configured under the key `zoom`.

```
name: "zoom"
toolset_name: "computer"
```